Claude Platform on AWS joins two companies in one commercial integration for access and billing. Anthropic operates the service, and Claude models run on infrastructure that Anthropic manages. AWS contributes the parts tied to the customer's AWS account: authentication by SigV4 request signing or by API key, access control based on AWS IAM, and billing through AWS Marketplace. Amazon Bedrock is arranged differently, because AWS operates the inference stack there.